**Fields of `compaction_control`**

`compaction_control`, the parameter of the Anthropic Python SDK tool runner (`client.beta.messages.tool_runner`, SDK 0.74.1 or later) that summarizes long conversation history, has four fields. Only `enabled` is required, and it is a Boolean that turns compaction on or off. The optional fields are `context_token_threshold`, `model` and `summary_prompt`. The smallest valid value is therefore:

```python
compaction_control={"enabled": True}
```

This description follows the Claude Cookbook tutorial of November 24, 2025, which advises Opus 4.6 users to prefer server-side compaction over this SDK-based mechanism.